**`The host says that another user owns or can change that session's file`**

In a Claude Desktop SSH remote session, the resume error `The host says that another user owns or can change that session's file` points to the owner or the mode of the saved session's file under `~/.claude/projects` on the host. Check both. One example cause is that `sudo claude` wrote the file as root. Another is that the file's mode is `0664`.